**Decision guide: should a workspace rate limit request include inherited values?**

The Rate Limits API, part of the Claude Admin API, reads a workspace's limits at `/v1/organizations/workspaces/{workspace_id}/rate_limits`. An override is a value stored on the workspace itself, and an inherited value is one the workspace takes from its organization. The optional `include_inherited` query parameter decides whether inherited values appear. Its default is `false`, and anything other than a boolean produces a 400 error.

*You want to audit only what was configured on the workspace.* Leave the parameter out. The response contains overrides alone, and a missing group means that the organization's limits apply to it.

*You want every applicable limit in a single request.* Send `include_inherited=true`. A rate limit group then gets an entry in `data` when it applies to the workspace and the organization has a value for it, whether or not the workspace overrides anything there. For a model group, access to any one of its models is enough for the group to apply.

*You want to add a first override to a group.* Send `include_inherited=true` here too. Setting a limit requires the group's `rate_limit_id`, and the default response omits groups with no override. The inherited view returns the groups you can set limits for, each with its ID.

*You want the full view but still need to know where each number came from.* Use `include_inherited=true` and read the `source` field on each limit:

| `source` | Meaning |
|---|---|
| `{"type": "workspace"}` | An override stored on the workspace |
| `{"type": "organization"}` | An inherited value, with `value` equal to `org_limit` |

`org_limit` holds the organization-level value for the same limiter type.